Stale status lines belong in the history. If turn three of a Claude API conversation ended with a progress note that is wrong by turn ten, deleting or correcting that note changes the prefix, and the prompt cache loses everything from there onward. The fresh note goes somewhere else: appended to the newest user turn, past the final cache breakpoint. Leaving old turns as sent and placing new text last is the recommended handling of per-request text under Claude prompt caching.